No propagator comes registered when OpenTelemetry for PHP is assembled in application code. A developer preparing to trace Claude API calls made with the Anthropic PHP SDK therefore supplies two things to the builder from `OpenTelemetry\SDK\Sdk`: the tracer provider, and a propagator for trace context. The propagator to supply is the instance returned by `TraceContextPropagator::getInstance()`, and the builder method that takes it is `setPropagator`, chained right after `setTracerProvider`.

```php
Sdk::builder()
    ->setTracerProvider($tracerProvider)
    // code-built setup: no propagator is registered otherwise
    ->setPropagator(TraceContextPropagator::getInstance())
    ->buildAndRegisterGlobal();
```